A product designer testing a local file tool for Claude wants harmless lookups to go through smoothly and overwrites to stop for a question. He asks the developer how the host app is supposed to tell the two kinds of tool apart.

The answer is tool annotations, hints that an MCP server attaches to each tool. The security reference of the `build-mcpb` skill, in Anthropic's `mcp-server-dev` plugin, says to set `readOnlyHint: true` on every read tool and `destructiveHint: true` on delete and overwrite tools. Hosts surface these in their permission UI, auto-approving reads and showing a confirm dialog for destructive calls.

The reference pairs this with splitting read and write into separate tools, so `list_files` and `read_file` would carry `readOnlyHint: true` while `delete_file` would carry `destructiveHint: true`. Its pre-shipping checklist includes having these annotations set.